There is a limit to how much context a single person can manage, so part of the work of organizing and owning context goes to Claude Tag, while the team stays in charge of the outcomes. That division of labor is how Kikoff's use of Claude in Slack was explained in Anthropic's November 2026 Claude Tag guide for startups. The view belongs to Alex Dejeu, engineering manager at Kikoff.